A carpenter named Rui met a client who doesn't share his language. The client set her phone on the kitchen table and had Claude translate their discussion of shelf heights and finishes. Back in his workshop, Rui wishes he had those details in writing.

The conversation took place through live translation, which is in beta on Pro, Max, and Ultra plans in Claude for iOS (iPhone only) and Claude for Android. It is saved as text in the chats of the person whose phone was used, which here is the client. To get a copy, Rui needs to ask her to share it with him. She will find it in her chats under a name made from the two languages, in the style of "English and French," and can share it from there.